**Q: Connector-only run of data-consolidate. Which tabs can't be built, and do they show up blank?**

Five tabs can't be built when the data-consolidate skill in Claude for Manufacturing has live connectors but no export files: production output, downtime, inspection, plan and lots. Lots is on the list because lot numbers come only from the MES (manufacturing execution system) or quality exports.

They don't appear as blank tabs in the consolidated workbook. The skill tells Claude to name each one as missing, not empty. Its reasoning is that an absent tab is a named gap, while an empty tab reads as "nothing happened."